The default request timeout in the Anthropic C# SDK limits how long a non-streaming call to the Claude API can run. It is 10 minutes. The `MaxTokens` value of the request affects it: if `MaxTokens` is below 20,000, the default timeout is shorter, down to 30 seconds. These values describe non-streaming requests that have no custom timeout configured.